On Claude Fable 5, effort (the Messages API's `output_config.effort`) is the primary control for balancing intelligence against latency and cost. Turning it down is less costly than it sounds: the lower settings still perform well and often beat `xhigh` on prior models. Two signs favor a reduction. One is a task that completes but takes longer than necessary, and the other is a preference for faster, more interactive work.